Getting out of a `for await` from inside a `switch` takes more than an unlabeled `break`, which would merely end the case and move on to the next event. TypeScript clients that stream Claude Managed Agents events face this when a `session.status_idle` arrives with a stop reason other than `requires_action` and reading should stop. The fix is a labeled loop: `loop:` goes in front of the `for await`, and the case exits with `break loop;`.

```typescript
const stream = await client.beta.sessions.events.stream(session.id);

loop: for await (const event of stream) {
  switch (event.type) {
    case "session.status_idle":
      if (event.stop_reason.type !== "requires_action") break loop;
      break;
  }
}
```